An hourly deployment in Claude Managed Agents (beta) accumulates many run records, one per trigger attempt, and troubleshooting usually concerns only the rejected ones. Asking for failures alone takes the `has_error` filter. TypeScript writes it as `client.beta.deploymentRuns.list({ deployment_id: deployment.id, has_error: true })` in a `for await` loop, raw HTTP as `GET /v1/deployment_runs?deployment_id=...&has_error=true`, and Python like this:

```python
for run in client.beta.deployment_runs.list(deployment_id=deployment.id, has_error=True):
    print(run.created_at, run.error.type, run.error.message)
```